The `tags` field of a project in the Claude Compliance API is a map, typed `map[string]` in the `ProjectRetrieveResponse` object that holds project details. It maps each tag key's text to the text of that key's value. The map is empty when tags aren't served for the project, so an empty result doesn't always mean that the project has no tags.